Replay testing of the "Finishing work" system prompt text, which tells Claude Fable 5.2 to persist until requested work is done, used recorded sessions from an agentic coding product at `medium` effort. With a version of the text, about half as many sessions ended with unfinished work that could have continued, and output tokens grew by about 30 percent. Endings where the model lists what remains and then stops were not removed. The model asks less often under this text, so retain your own confirmation step for risky or irreversible actions.